**Worked example: an agency's week with the PaidSync.ai plugin**

Consider an agency that manages ad accounts for many clients and has added Google Ads and Meta Ads Skills by PaidSync.ai from the Claude marketplace. The steps below use three of the plugin's skills as its listing describes them.

**1. Choose how to supply data.** The skills can work from the agency's exports, or live through the bundled PaidSync connector, which connects to `mcp.paidsync.ai`. This agency uses exports.

**2. Triage all accounts.** The agency gathers three items: a weekly manager account export, the client targets sheet and a disapproved ads export. From these, `agency-weekly-check` triages every client account in a single pass and ranks each one. The skill is intended for agencies and for anyone running many ad accounts.

**3. Check one client's spend.** For a client with an agreed monthly budget, the agency provides month-to-date daily spend exports, which may come from Google Ads, Microsoft, Meta or LinkedIn. The `ad-budget-pacing` skill projects where spending will land by the end of the month compared with that budget and proposes budget moves. The listing states that the skills ask for the user's approval before any change.

**4. Report to the client.** A prompt such as "weekly report" or "how did we do" suits `ads-results-recap`. It writes up results across Google Ads, Microsoft, Meta, LinkedIn and GA4 (Google Analytics 4) exports. The period can be weekly, monthly or any other span, and the reader can be a client, a boss or the owner.